**Drawing a theory of change in chat with Claude**

A theory of change is an account of why a program's activities should lead to the result it aims for. Most nonprofits have one somewhere, either implicit in how the team talks about its work or drawn up once for a funder and rarely revisited. Its usual visual form is a logic model, a set of boxes joined by arrows.

Claude can draw this picture inline in a chat. It lays out the program's causal chain as connected boxes that run from inputs through outcomes to impact, and it makes every arrow between the boxes clickable. A click surfaces a short note naming the assumption that the link depends on.

The approach fits a team that knows what its program does but has never drawn why it works. Filling in the boxes is usually easy, since they are the standard logic model categories. The arrows are harder, and they are where programs tend to fall apart, because each one rests on assumptions that rarely get written down. Clicking through them is often the first time those assumptions are stated plainly.

Starting takes no uploaded files. A sentence or two covering who the program serves, what it does and what outcome it aims for gives Claude enough to fill in the causal logic between.

Any single link can be examined more deeply. When a user clicks an arrow, or asks Claude in a message to focus on one link, Claude expands on three things: the assumption itself, what typically breaks it, and the early signal that would show whether it is holding.